**Is there a catch to deleting earlier thinking from a Claude chat?**

*New here. Old reasoning gets billed as input again, so why wouldn't everyone just remove it?*

The Claude API has a control for that, called thinking block clearing, which takes thinking blocks from earlier turns out of the conversation. It comes with two costs. Claude no longer has the reasoning that was cleared, so later turns can't draw on it. The prompt cache also misses starting at the first cleared block, which matters because prompt caching would otherwise bill those earlier turns, thinking included, at the cache read rate. Decide by asking whether later turns need that reasoning and how much the conversation relies on cache hits.